Slides full of claims leave Kenji unconvinced. As a solutions architect at a consultancy, he wants to watch an AI feature actually working inside someone's product before he recommends anything to a client. The webinar "Building Products on Claude Opus 4.6 — A Customer Success Story with Shortcut and Hex," available on demand from Anthropic, includes two live product demos. In one, Shortcut shows how it integrated Claude Opus 4.6 into its product; in the other, Hex does the same. Anthropic says the demos use "real workflows and real results." The companies are represented by Nico Christie, Shortcut's Co-Founder and Chief Product Officer, and Olivia Koshy, Product Lead at Hex.